Every morning a warehouse planner wants a list of the products closest to running out, and the agent she inherited checks items one by one through a long chain of tool calls. The `forecasting` skill in the StockPilot workshop (Code with Claude 2026, W5) addresses this kind of sweep, such as the daily low-stock check. When days-of-cover is needed for many SKUs at once, it tells the agent not to loop tool calls and to run a batch script instead:

```bash
python .claude/skills/forecasting/batch_days_of_cover.py 20
```

The command returns the 20 most urgent SKUs as JSON, ranked by days-of-cover. The skill notes that this single run replaces the 100+ `get_stock_level` / `get_sales_velocity` calls that the original StockPilot agent made on eval task F1.